`sandbox.excludedCommands`, Claude Code's list of commands to run outside the Bash sandbox, can be set in any settings file, and the entries combine into one list. Two conditions cause entries to be ignored. When certain managed or `--settings` keys are set, Claude Code ignores the entries in `.claude/settings.json` and `.claude/settings.local.json`. On Linux and WSL2, it ignores the whole list while `CLAUDE_CODE_SUBPROCESS_ENV_SCRUB` is set to `1`.